# Dust and the "AI operator"

Dust is a European software startup and a Claude Platform customer. Its product is a multiplayer AI platform for human-agent collaboration: a shared workspace in which teams build, deploy and manage AI agents connected to their company knowledge, tools and workflows. The agents are model-agnostic, meaning they are not tied to one model. They read from a company's stack and write back to it, updating the CRM, drafting a report or kicking off a workflow, without anyone writing code. According to Anthropic's case study of Dust, teams at companies like Datadog, Vanta and 1Password use the platform and together had deployed more than 300,000 agents.

The company's premise is that the most useful agents are built by the people closest to the work. Dust calls them AI operators. Its examples are a RevOps lead automating deal prep, a chief of staff rebuilding onboarding, and a support manager who turns ticket routing into a system. "They're not always engineers," said Stanislas Polu, co-founder and CTO of Dust. He tied the premise to trust: "You can't save time with AI you don't trust." Dust's goal, he said, was agents accurate and capable enough that enterprise teams trust them to do real work, not just answer questions.

Dust supplies the orchestration, trust and enterprise infrastructure around models like Claude. That includes the no-code agent builder, a retrieval pipeline connecting more than 100 data sources, a framework for delegating work across sub-agents, and an LLM picker, with an automatic router described in the case study as coming soon. Three governance features (permission-aware retrieval, role-based access and audit logs) keep each agent within the data and tools its user is cleared for.